The bash auto-approval allowlist in Claude Code grew in two consecutive releases. Version 2.1.71 added these commands:

```
fmt comm cmp numfmt expr test printf getconf seq tsort pr
```

Version 2.1.72 added six more, reducing permission prompts for common read-only operations:

```
lsof pgrep tput ss fd fdfind
```